**Create, read and update tools in the Statsig connector for Claude**

The Statsig connector for Claude lists a create tool, a read tool, and an update tool for each of three resource types, namely gates, experiments, and dynamic configs:

```
gate_create
gate_read
gate_update
experiment_create
experiment_read
experiment_update
dynamic_config_create
dynamic_config_read
dynamic_config_update
```

Creating resources needs write access, and updates require confirmation. Whether a given tool is available depends on the user's access and project configuration.